**Q: My MCP server needs to ask the user something mid-tool-call. I just send an elicitation request down the SSE stream like before, right?**

Not in revision 2026-07-28 of the Model Context Protocol (MCP) Streamable HTTP transport. Versions `2025-03-26` through `2025-11-25` let servers send requests on Server-Sent Events (SSE) streams, but under 2026-07-28 the server does not issue its own JSON-RPC request when it needs something from the client. This covers sampling, elicitation and roots alike.

The replacement is Multi Round-Trip Requests (MRTR). Your server answers the client's request with an `InputRequiredResult`, and that result holds `inputRequests` describing what it needs. To ask the user a question, you would put an `elicitation/create` input request there. The client supplies the answers by retrying its original request.